An operations coordinator at a nonprofit has just taken over a colleague's paperwork duties. Before she sends anything out for signing, she wants to check two things about the document account she is using: whose profile it is, and which workspaces belong to it.

The Lumin extension in the Claude marketplace has two account tools that answer these questions. `get_lumin_user_information` accesses a user's profile, which settles her first question. `get_workspace_list_of_user_on_lumin` lists a user's Lumin workspaces, which settles the second. The pair corresponds to two capabilities that Lumin's listing names, accessing user profiles and browsing workspaces. They are two of the extension's seven tools; the other five handle signature requests, file uploads and the conversion of Markdown into PDF.